**Building an exclusion list that nobody needs**

A developer at a parking garage operator spends an afternoon listing internal hostnames that should bypass the company gateway, worried that calls to the garage's occupancy servers will be routed out through it.

An MCP tunnel in Claude Enterprise makes that list unnecessary. Only the stack's connections to Anthropic use the forward proxy, so `NO_PROXY` is not needed. One variable does the work, and it goes on two parts of the tunnel stack, the setup component and the tunnel client:

```yaml
HTTPS_PROXY: http://proxy.example.corp:3128
```

The address begins with `http://`, even though the variable's name says HTTPS. `HTTP_PROXY` must be left unset. The developer can discard the hostname list, remove any `HTTP_PROXY` line from the draft configuration, and confirm that both components carry the `HTTPS_PROXY` value.